A wedding planner tracks each venue booking as an Asana task. She wants a script that reads the conversation on a task, leaves a note for the caterer, and later fixes a typo in that note.

Asana calls these entries stories. The endpoint reference in the asana-api skill of Anthropic's claude-tag-plugins repository says that `GET /tasks/{task_gid}/stories` returns a task's comments and system activity, offset-paginated. Every story has a `type` of `comment` or `system`, so her script can tell people's remarks apart from system activity.

To leave the note, she calls `POST /tasks/{task_gid}/stories` with `text` for plain wording or `html_text` for rich wording. A success returns `201`. Only comment stories can be created this way.

```json
{"data": {"text": "Menu confirmed for Saturday."}}
```

The typo is fixed with `PUT /stories/{story_gid}`, which edits her own comment, and `DELETE /stories/{story_gid}` deletes it.